**Q: Where does `"role": "user"` go in a C# request to Claude? I can't see it anywhere in the example I was handed.**

The C# example in the Claude API quickstart has no role property to set. It writes the user's turn as a `UserMessageParam` and fills in only `Content`, which holds the question string.

With the Anthropic C# SDK, you await `client.Messages.Create` and pass it a `MessageCreateParams` object. The quickstart sets three properties on that object: `Model` is `Model.ClaudeOpus5_6`, `MaxTokens` is `1000`, and `Messages` is a bracketed list containing the one `UserMessageParam`.

```csharp
using Anthropic;
using Anthropic.Models.Messages;

var client = new AnthropicClient();

var message = await client.Messages.Create(new MessageCreateParams
{
    Model = Model.ClaudeOpus5_6,
    MaxTokens = 1000,
    Messages =
    [
        new UserMessageParam
        {
            Content = "Give me three ideas for a rainy afternoon.",
        },
    ],
});
```